The first two steps of the enterprise review checklist for Agent Skills are reading and testing. Step one is to read all Skill directory content: `SKILL.md`, every referenced markdown file, and any bundled scripts or resources. Step two is to verify that script behavior matches the stated purpose, by running the scripts in a sandboxed environment and confirming that outputs align with the Skill's description. The checklist is completed before deploying any Skill, from a third party or from an internal contributor.